**Is the tool list needed in the system prompt too?**

A developer of a math tutoring app passes her calculator and quiz functions in the request. She also copies their schemas into her own system prompt, in case Claude would otherwise not be told about them.

The Claude API already does this job. When a call includes the `tools` parameter, the API builds a special system prompt that instructs the model to use the tools and supplies the context they need. After an opening line stating that tools are available, its variable parts come in this order, with some fixed sentences between them:

```text
{{ FORMATTING INSTRUCTIONS }}
{{ TOOL DEFINITIONS IN JSON SCHEMA }}
{{ USER SYSTEM PROMPT }}
{{ TOOL CONFIGURATION }}
```

Her tutoring instructions land in the third slot, following the definitions and ahead of the tool configuration. The schemas she copied would duplicate what the constructed prompt already contains, so she removes them.